There is a `break` right under the "session ended" case, yet the code that follows the loop in a board-game rules helper is not reached when that event arrives. The developer suspects the platform, but the cause is TypeScript's own control flow.

A Claude Managed Agents event loop usually places `switch (event.type)` inside `for await`. A plain `break` there leaves only the switch, and the loop goes on waiting for another event. Labeling the loop fixes it, because `break loop` exits the whole statement:

```typescript
const stream = await client.beta.sessions.events.stream(session.id);

loop: for await (const event of stream) {
  switch (event.type) {
    case "agent.message":
      // show the text
      break; // leaves the switch only
    case "session.status_idle":
      if (event.stop_reason.type !== "requires_action") break loop;
      break;
    case "session.status_terminated":
      break loop;
  }
}
```

The labeled form belongs on the statuses that end the turn. An idle event with `requires_action` keeps the plain `break`, since the session is waiting on the client.